**Does Claude's Zoom plugin have anything on putting a Zoom meeting inside a React Native app?**

It does. The partner-built Zoom plugin for Claude, which lives in the GitHub repository anthropics/knowledge-work-plugins, includes a use-case guide titled "React Native Meeting Embed". Its subject is exactly that situation: Zoom meetings running inside a mobile app built with React Native. The guide sits at `partner-built/zoom-plugin/skills/general/use-cases/react-native-meeting-embed.md` and covers when the approach fits, which two skills to chain, and the typical flow from backend token to teardown. It belongs to a plugin whose broader purpose is planning, building and debugging Zoom integrations.